Engineers in a branch office report that Claude Code requests time out. Aisha, the network administrator, opens the error events and finds no server-assigned `request_id` to track each failed call by.

Claude Code's OpenTelemetry events offer a second identifier, `client_request_id`. It is a UUID generated by the client and sent as the `x-client-request-id` request header. It pairs a request with its response, and it remains available for failures such as timeouts that never produced a server `request_id`.

Aisha finds it on `api_request` and `api_error` events when Claude Code uses a first-party API connection. It is absent on third-party provider backends, on some background requests, and on retries through the non-streaming fallback. Her query therefore reads `client_request_id` from `api_error` events and tolerates rows where the attribute is missing.